**Practice problems: sorting leads with the speed-to-lead skill**

These problems apply the rules that the speed-to-lead skill in Anthropic's Small Business plugin gives Claude. The skill uses four buckets for inbound inquiries: Hot (route to a human now), Qualified (reply and book), Unclear (reply with one question), and Out of scope (reply honestly and refer on).

**Problem 1.** A curt, impolite message requests a service the owner offers, inside the owner's area, with no deadline. Which bucket applies?

*Answer:* Qualified. The skill's rule reads "Out of scope is about fit, not about tone." Claude routes the message, and the decision is left to the owner.

**Problem 2.** One email asks about three separate jobs of different sizes. How many buckets does it receive?

*Answer:* One. Claude sorts the whole inquiry on the request with the highest value.

**Problem 3.** An inquiry fits the owner's profile, and Claude is torn over whether it is Hot or Qualified. Which should it choose?

*Answer:* Hot, the more attentive of the two. If the lead was merely qualified, the owner has lost one glance. If it was hot and Claude had marked it qualified, the owner could lose the job.

**Problem 4.** A message names the service and the timing but gives no location, and the owner travels only within a set radius. What should the reply contain?

*Answer:* The inquiry is Unclear, so the reply asks one question, where the work is, because that answer changes the outcome.